**Getting the bytes of an upload, or learning why they are missing (Inference hooks)**

A Claude Enterprise AI security server that inspects uploads through the beta file checks either receives the entire file or is told it was withheld. The file comes as the upload route received it, encoded per RFC 4648 section 4 with padding, in a `data` field under the type `base64`. An organization that hasn't turned content on gets the reason `not_enabled`, and a route that sends no content gets `not_supported`. Any other case has a `null` reason. All three fall under the type `not_sent`. Both shapes belong to the Inference hooks file frame's `content` object.

```json
"content": { "type": "not_sent", "reason": "not_supported" }
```